**The motivation behind SEP-973**

SEP-973, a Model Context Protocol (MCP) proposal created on 2025-07-15, addressed a display problem: implementations exposed only namespaced metadata, which forced clients to show generic labels with no visual cues. The proposal answered with two optional fields. The `icons` field makes it immediately clear which tool or resource source is in use, for example in a slash command interface. The `websiteUrl` field lets a client send users to more information with a single click.